The financial analysis plugin is the core of Anthropic's financial services plugins for Claude. It builds comparable company analyses, discounted cash flow (DCF) models, leveraged buyout (LBO) models, and 3-statement financials. It also carries the shared tools and all of the shared MCP (Model Context Protocol) connectors for financial data providers. The add-on plugins, such as investment banking and equity research, build on it, so add financial analysis before any of them.